**What `accept` triggers: a repeated MCP tool call**

An `accept` response to an MCP elicitation (an MCP server's request that a person act before a tool call can finish) causes Claude Managed Agents on Amazon Bedrock (beta) to make the tool call again with the same input. The service writes no second `agent.mcp_tool_use` event for the repeat. If the first call already changed something, that change can happen twice. The repeat is skipped, and the call ends with an error result, when the tool has been removed or disabled or its `mcp_servers` entry has changed.